**`initialPrompt` in Claude Code agent frontmatter**

`initialPrompt` is a field that Claude Code agents could declare in their frontmatter starting with version 2.1.83, released on March 25, 2026. Frontmatter is the metadata block at the top of a file. Declaring the field caused a first turn to be submitted automatically, so the opening turn did not have to be sent by hand.